The TRES GraphQL query `internalAccount` returns wallet data, and it can be asked for both `balances` and `positions`. According to the `tres-asset-balance-validation` skill in the TRES Finance plugin for Claude Code, requesting both together will time out for large organizations. The skill therefore splits the work into two separate queries, and the first fetches wallets and balances only, with no positions.